**Troubleshooting: Cowork asks members to approve the same connector tool on every use**

*Symptom.* Members of an organization report that Cowork now requests approval each time it uses a connector tool that makes changes, although one approval used to be enough. Tools that only read data behave as before.

*Likely cause.* The organization's "Always allow" option for connector tools in Cowork may have been turned off. With the option disabled, every use of a connector tool that can make changes requires approval. The setting does not touch read-only connector tools, which fits the report.

*How to check.* Query the Claude Compliance API activity feed for the two types that track the option:

```http
GET /v1/compliance/activities?activity_types[]=org_cowork_mcp_always_allow_disabled&activity_types[]=org_cowork_mcp_always_allow_enabled
```

An `org_cowork_mcp_always_allow_disabled` activity confirms that the option was disabled for the organization. An `org_cowork_mcp_always_allow_enabled` activity records the opposite change: members may approve a change-making connector tool once and let its later uses go through automatically. Compare `created_at` on the records to see which change came last.

*Who made the change.* Both activity types always include `actor`, which can be a `UserActor`, an `APIActor`, an `UnauthenticatedUserActor` or one of several other actor kinds. The remaining fields, `type`, `id`, `created_at`, `organization_id` and `organization_uuid`, are optional, and the two organization fields may also be null. The same set of fields appears on the `org_cowork_enabled`, `org_cowork_disabled`, `org_cowork_remote_enabled`, `org_cowork_remote_disabled` and `org_cowork_otlp_settings_updated` activities.

*What this does not explain.* A change in how read-only connector tools behave has some other cause, since neither activity describes a setting that applies to them.